**Q: I registered my identity provider's URL with Anthropic without the trailing slash that appears in its tokens. URLs get normalized, so that can't be why federation fails, can it?**

It can. Workload Identity Federation on Claude Platform requires the JWT's `iss` (issuer) claim to equal the registered `issuer_url` byte for byte. The scheme, the port and any trailing slash all count, and a difference of one character fails verification with a `401` `authentication_error`. Print the claim from the token you sent:

```bash
jq -rR 'split(".")[1] | gsub("-";"+") | gsub("_";"/") | @base64d | fromjson | .iss' <<< "$JWT"
```

Compare that output with the `issuer_url` on your federation issuer and make the two strings identical.